**Q: If I narrow a join to the dates my exports overlap, will Claude for Manufacturing's `data-consolidate` skill cut an old order that's still open?**

No. The window applies differently by kind of record. Activity tabs (`production_output`, `downtime_events`, `inspection_results`, `plan`, `operation_actuals`) are scoped to the overlap, and a row outside it is Class 7, the skill's class for out-of-window rows.

Open commitments, meaning open `sales_orders` lines and open `production_work_orders`, are kept by status whatever their dates, so an open order is in scope until it closes. A sales order line carrying only a promised date is never out of window for lacking an order date. Closed commitments, such as a shipped sales order or a closed production work order, count as activity and are scoped by their own close or ship date.